**Q: Setting up my editor to hack on the Anthropic Ruby SDK. A colleague told me I can have Ruby LSP and Solargraph installed together and that they cover different things. True?**

That matches what the CONTRIBUTING.md of anthropics/anthropic-sdk-ruby says about editor support. It describes Ruby LSP as having "quite good support for go to definition, but not auto-completion." Solargraph gets the reverse assessment: quite good support for auto-completion, but not for go to definition. The guide states for each tool that it can be installed alongside the other, so when working on the Anthropic SDK for Ruby you don't have to choose between them.